Your Anthropic account team takes requests for access to self-hosted Claude Managed Agents, so contact them if you don't have it yet. A different path applies when you belong to a Claude Console organization that already has access. In that case, sign in to the Claude Console at platform.claude.com and switch to the organization that holds the access.